**Why 0.983 beats 0.398 in chunk retrieval**

Suppose a question about a company's software engineering department is compared with two stored chunks of a report. Its cosine similarity (the cosine of the angle between embedding vectors) is 0.398 for Medical Research and 0.983 for Software Engineering. The higher score wins, so Software Engineering is the chunk retrieved for Claude's prompt. These figures come from an imaginary model whose embeddings hold just two numbers, one for medicine and one for software engineering, in the Claude Academy retrieval-augmented generation (RAG) example.